The 4D framework is the model at the center of AI Fluency, as taught in Claude Academy's "Collaborating with AI" collection. Its four Ds are Delegation, Description, Discernment, and Diligence. Learners use the 4D framework to collaborate with AI effectively, efficiently, ethically, and safely, and Claude Academy introduces it in "AI Fluency: Framework and foundations".